**Q: One of our repos isn't in our Claude Security scan project anymore, and I'm fairly sure it was there on Monday. Which event should I look for to see who took it out?**

Look for `claude_security_scan_project_asset_removed` in the Claude Compliance API activity feed. This activity, object `ClaudeSecurityScanProjectAssetRemoved`, records that a repository was removed from a Claude Security scan project; "asset" in the name refers to the repository.

```
GET /v1/compliance/activities?activity_types[]=claude_security_scan_project_asset_removed
```

The event carries `actor` (who removed it), `asset_id` (the repository), `scan_project_id` (the project it was removed from, such as "spj_...") and `workspace_id`. Its counterpart for additions is `claude_security_scan_project_asset_added`, which has the same four fields.